# Handoff note: what the on-call team inherits with our claude.ai MCP tunnel

You are taking over a Claude Enterprise MCP tunnel. It exposes our internal Model Context Protocol (MCP) servers to colleagues in claude.ai through a stack of containers: `tunnel-client`, `mcp-proxy` and `setup`.

**Deployment.** Our install lives on a Linux host, so we used Docker Compose. If the platform team moves it into Kubernetes, the matching method is Helm. Each of the two setup paths has you test a tool call, so budget time for that step.

**Traffic.** The stack needs outbound connections; `tunnel-client` opens them to Anthropic with a connect token. Our egress passes through an HTTP forward proxy, which is a supported way for the stack to reach Anthropic. Don't confuse that forward proxy with `mcp-proxy`, the stack's own proxy that matches each request's hostname to a route.

**Two kinds of settings.** The distinction above decides what a change request is about:

- Stack configuration consists of proxy settings and chart values.
- Network requirements consist of hostnames, ports, and forward proxy settings.

A firewall change therefore gets checked against the network requirements, and a change in how the stack's proxy is set up is a configuration matter.

**Certificates.** Today `setup` creates the proxy's server certificate and the certificate authority (CA) behind it, using the tunnel certificate API, which is in beta. Supplying our own certificates is the alternative that avoids this API. Before proposing that switch, confirm that both our CA and our server certificate satisfy the tunnel's certificate rules.